# Choosing between Auto and Manual in Claude Science

Claude Science lets Claude analyze your data in a chat by writing and running code. How independently Claude goes about it depends on a permission setting, which you find in the message box. There are two choices.

| | **Auto** | **Manual** |
|---|---|---|
| Does Claude stop to ask? | It keeps working and doesn't stop to ask about each step | It asks before using new tools or opening new sites |
| What comes before an action? | Automated safety checks, before most actions | A question to you, when the tool or site is new |

**Pick Auto if you'd rather not be interrupted.** Claude carries on from step to step without a question at each one. Automated safety checks run before it takes most actions. Note the wording: the checks precede most actions, which isn't the same as all of them.

**Pick Manual if you want to be asked.** Claude puts the question to you before it uses a new tool and before it opens a new site. This suits someone who wants to see which tools and sites Claude reaches for.

**If you can't decide, start with either one.** The choice isn't locked in, since you can switch whenever you like. Keep in mind that the setting governs the entire conversation, not one message, so the option you select is the one in force for that chat until you change it.